**Writing file paths inside a Claude Code plugin**

*Validation is complaining about my component paths. I've been writing `./` in some places and bare folder names in others. And what about scripts my hooks call?*

Two different rules are involved. For component paths, begin each one with `./`. Claude Code's plugin validation reports any component path that doesn't start that way, which is what the bare folder names are triggering.

Inside hook commands and MCP server configs, refer to your plugin's files with the `${CLAUDE_PLUGIN_ROOT}` variable, in the form `${CLAUDE_PLUGIN_ROOT}/...` followed by the file's path. That is how a script called by one of your hooks should be referenced.

After correcting the paths, run validation again from your shell:

```bash
claude plugin validate --strict ./your-plugin
```

A clean run prints `✔ Validation passed`.